# Questions and answers about Ask Claude in Claude for Government

Ask Claude is a panel in the Claude for Government admin portal that answers administrators' questions about the product and their deployment.

**Do my questions spend my organization's credits?**
No. Asking Claude in this panel leaves the organization's credits untouched.

**Which model answers? Is it one that my seat tiers allow?**
Anthropic makes that choice, and the set of models permitted by your seat tiers doesn't restrict it.

**Where is my question processed?**
At a model endpoint that sits inside the Claude for Government FedRAMP High boundary. The request carries your question, the conversation so far, and whatever Claude reads in order to answer.

**Does the service store what I asked?**
The Claude for Government service doesn't log or keep your questions, Claude's answers, or the data that Claude read. Its record consists of who asked, when they asked, which kinds of data were read, and counts like the number of tokens used. For what Anthropic keeps from model requests, consult the separate terms on data storage and retention.

**I clicked Draft a support case. Has support received it?**
Not yet. When **Draft a support case** appears beneath an answer, clicking it makes Claude write the case and nothing more. To send it, click **Copy and open Support**, then paste the text into Anthropic's support chat. That chat, unlike the model endpoint, is outside the FedRAMP High boundary.